**Q: I thought every remote MCP server had to go through an MCP tunnel to work with Claude. Mine is already on the public internet. Do I still set one up?**

No, connect to it directly. MCP tunnels give Claude a path to Model Context Protocol (MCP) servers inside a private network, and a server that is already reachable from the internet doesn't need that path. You have three direct options:

- The Messages API MCP connector
- The Claude Managed Agents MCP connector
- A custom connector in claude.ai

Keep tunnels for servers that can't have a public endpoint, or for networks that can't allow inbound traffic from Anthropic's IP addresses. Tunnels are available in Claude Enterprise and are in research preview on Claude Platform.